Decks and documents that Claude creates for sales work can be finished together with a team. A manager or sales engineer has two ways to contribute: edit a slide directly, or leave a comment that asks Claude to make a change. A territory review deck is one example, since others, such as the rep's manager, can comment on each slide before the meeting.